**Timeline of an incident under the claude-tag-oncall plugin**

The claude-tag-oncall plugin equips Claude Tag, the @Claude agent in Slack, with oncall skills. Four of them cover the life of an incident channel, a short-lived channel opened for an incident.

**Claude arrives in the channel.** `incident-init` immediately loads the oncall memory (the workspace's shared oncall notes), selects the section for the matching team, and posts a single short message. When the channel was plainly opened for a live outage, it passes directly to the investigation although nobody has asked. Responders then see a briefing in place of a blank channel: what broke, why, and a proposed fix awaiting a person's confirmation.

**The investigation proceeds.** `incident-investigate` triages, investigates, reports findings that a human can check, and fixes the problem where possible. Incident channels are its main setting, though it also works in a team's monitoring channel, in the thread of whatever raised it, when an alert lands or someone asks there.

**The incident stays live.** `incident-sitrep` posts a situation report, a short status update for late arrivals and people outside the team. It holds a two-sentence TL;DR, the impact, what changed since the previous report, what is in progress and who has it, what is needed, the next update time, and one chart.

**The incident ends.** `incident-postmortem` writes a one-screen summary for people who weren't there: what happened, impact, timeline, why, fix, follow-ups, and one chart. It becomes the incident's final pinned post, and edits go into that post in place. If write-ups live elsewhere, in the team's doc tool or the person's own copy, only a link is posted and nothing is pinned. A person edits and publishes the postmortem.